**Tools as the backbone of Claude Code**

Tools are the backbone of how agents such as Claude Code work. Most AI assistants simply take text in and return text out. With tools, Claude Code can determine when to execute code in order to get closer to completing a task. A file-reading tool and a web search tool are two examples among many possible capabilities.